**Q: Once a Claude conversation moves on to turn five, is the cache point I set at turn four dead?**

No, it is still a valid place to read from. In Claude API prompt caching, a breakpoint is a `cache_control` marker that ends a cached prefix. Appending turn five adds content after the turn-four breakpoint and leaves the bytes before it as they were, so that prefix continues to match.

This is why hits accrue incrementally. You mark the last content block of each newly appended turn, each request reuses the conversation that came before it, and the reusable prefix grows with the conversation. What does break an earlier breakpoint is a change ahead of it, such as a rewritten earlier message, an edited system prompt or a different tool list.